**We get people asking to see their data, but also plenty who want it deleted or corrected. Am I right that the Privacy Legal plugin can help with all of those, not just access requests?**

You're right. The `dsar-response` component of the Privacy Legal plugin, listed on the Claude marketplace, is named for the Data Subject Access Request (DSAR), but its listing also covers deletion, portability and correction requests. It walks through the request with you and drafts the response. The steps that the listing names include verifying identity, locating the data system by system, and assessing exemptions. The plugin's overall description adds that it drafts DSAR responses within statutory timelines.